Suggesting higher-performing versions of an organization's existing templates is one of the longer-term features advertised by a plugin in the Claude marketplace. The process, as its listing describes it, unfolds over time: winning content is identified, that content is benchmarked across the organization, and improved template versions are proposed. These claims come from the listing for Docfarm.